A code-review bot uses Claude Opus 4.7 on Microsoft Foundry (hosted on Anthropic), where long review sessions get their early turns summarized automatically. Its maintainer plans a move to Microsoft Foundry (hosted on Azure) and assumes the same model keeps that behavior.

That summarizing is threshold compaction, a beta Messages API feature that condenses older context at a token threshold, and its model support differs between the two Foundry hosting options. The Claude Fable models (5.2, 5.1, 5), the Claude Mythos models (5.2, 5.1, 5), Claude Opus 5.6, Opus 4.7, Opus 4.6 and Claude Sonnet 4.6 are listed for Anthropic hosting but not for Azure hosting.

The maintainer has two choices: stay on Anthropic hosting with Opus 4.7, or move and switch to a model listed under both options, namely Claude Opus 5.5, Opus 5, Opus 4.8, Sonnet 5.6, Sonnet 5.5, Sonnet 5 or Haiku 5.5.